A cleanup script for Claude Managed Agents might look at which environments exist, inspect one, remove a session, and then archive or delete the environment, bearing in mind that an environment cannot be deleted while any session references it. The Claude PHP SDK covers these steps in its beta namespace. Session removal is `$client->beta->sessions->delete($session->id)`, and the environment operations are `list`, `retrieve`, `archive` and `delete` on `$client->beta->environments`.

```php
$all = $client->beta->environments->list();
$env = $client->beta->environments->retrieve($environment->id);

$client->beta->sessions->delete($session->id);

// only if no sessions reference it
$client->beta->environments->delete($environment->id);
```